`allow_mcp_servers: true` and `allowed_hosts` are the two ways to let an agent's MCP servers through `limited` (deny-by-default) networking in a Claude Managed Agents environment. Either set the flag, or add each MCP server domain to the host list. If neither is done, creating a session for an agent that declares those servers fails with a 400 that names the blocked hosts. The flag in JSON:

```json
{"networking": {"type": "limited", "allow_mcp_servers": true}}
```